Reading the Terraform files isn't enough to learn what a Slack channel will lose when it's removed from Claude Tag. Destroying the channel resource (`anthropic_beta_claude_tag_slack_channel`) also erases configuration that Terraform doesn't surface, the channel's list of plugins among it, and the removal can't be undone. Before the destroy, check the channel in claude.ai. That check comes first in the destroy step, ahead of exporting transcripts and deleting the resource block. Access to the beta Claude Tag API is limited to Claude Enterprise organizations.